**Q: My agent on Claude Managed Agents runs a command-line tool that needs an API key. It's not an MCP server, so I figured vaults don't apply. How do I get the key in there?**

Vaults, the Managed Agents resources that store credentials, cover this case too. Besides MCP credentials, a vault can hold `environment_variable` credentials, meant for non-MCP services such as CLIs, SDKs and direct API calls. The vault attaches to the session through `vault_ids`.

The real secret is substituted at egress, meaning when the request leaves the sandbox. Inside the sandbox, the agent's tools see only a placeholder. That protection has one limit: if a service sends the secret back in a response, the sandbox can then see the actual value.